**Q: I lost track of a webhook's signing secret on Claude Platform on AWS. I have `GetWebhook`, so I can just fetch the webhook and read it back, can't I?**

That won't work. Webhook signing secrets are write-only. The `aws-external-anthropic:GetWebhook` IAM action authorizes `GET /v1/webhooks/{id}`, and it returns webhook metadata only. The signing secret is not part of what comes back.

The same rule helps when you assign permissions: granting `GetWebhook` lets someone inspect a webhook's metadata without exposing its signing secret through that route.

Rotating the secret is a separate operation. It goes through `POST /v1/webhooks/{id}/regenerate_signing_secret` and is authorized by a different action, `RotateWebhookSecret`.